**Q: I assume that when CodeRabbit looked at AI-written pull requests, the main problem was broken builds and failing tests. Correct?**

No. The team at CodeRabbit, an AI code review platform, studied AI-generated pull requests across its customer base and found that the most frequent failure mode was code that looked healthy. It compiled and it passed tests, yet it still didn't solve the problem it was built to solve. Anthropic's May 27, 2026 article on CodeRabbit describes this as a trend that the company noticed climbing alongside the faster throughput of AI coding tools: working code that doesn't do what the team actually meant to build.